Whether webhooks can warn you about a customer-owned storage bucket on Claude Platform depends on how the bucket is used. If a workspace uses it for Sealed Safety Data, Anthropic's daily check includes it. A bucket that workspaces no longer use, shown by the `draining` status, is included as well. One that gets nothing except Transcripts and Safety Cases is a case where you shouldn't count on `external_storage.failed` or `external_storage.recovered`, the beta organization webhook events.